**Is the automatic retry on refusals only for Opus?**

*A teammate told me Claude's server-side fallback is an Opus-only thing. We run Sonnet 5.5 in production, so are we out of luck?*

Your teammate is mistaken: `claude-sonnet-5-5` is supported. Server-side fallback has the API retry a refused request on another model in the same call, and it supports ten models:

- Fable: `claude-fable-5-2`, `claude-fable-5-1`, `claude-fable-5`
- Mythos: `claude-mythos-5-2`, `claude-mythos-5-1`
- Opus: `claude-opus-5-6`, `claude-opus-5-5`, `claude-opus-5`
- Sonnet: `claude-sonnet-5-6`, `claude-sonnet-5-5`

Before relying on it in production, take into account that the feature is in beta. It requires the beta header `server-side-fallback-2026-07-01` and is available on the Claude API and on Claude Models on Google Cloud (Anthropic managed).